**Setting up Claude for Financial Advisors**

Claude for Financial Advisors is set up by installing the plugin in Claude and then starting with this prompt:

```
Onboard me to Claude for Financial Advisors
```

A guided setup follows and walks the user through connecting their tools. The user decides which tools to connect. Anthropic describes the setup as easy and says it does not require help from IT.